**Questions and Answers on Limiting a Compromised Agent**

The answers reflect Anthropic's "Zero Trust for AI Agents" guide.

*Why does each agent instance need its own identifier?*
Without a distinct identity, correlating logs during an incident becomes guesswork, and nobody can tell which agent accessed a resource, triggered an error or made a decision. The guide asks for a unique, cryptographically rooted identifier that persists across the agent's actions, so that audit logs can be filtered by agent, sequences of actions rebuilt and outcomes tied to specific instances.

*Can several agents use one set of credentials?*
No. Each agent should have its own. Handing the same credentials to multiple agents leaves the risk uncompartmentalized.

*What is Least Agency?*
It is the practice of giving an agent access only to the systems its function needs, paired with deny by default at all times. The guide says this is best done by limiting the accounts provided to agents. Database access via API, for instance, stays at read unless the agent needs to write, and it covers only the necessary data. A compromised agent or stolen credentials would then have a severely limited blast radius, or extent of possible damage.

*When should a human step in?*
Escalation triggers settle this by naming what requires review before the agent proceeds. High-value transactions, sensitive data categories and communications with external parties might all qualify, and thresholds should weigh security against operational efficiency. Claude Code supports this natively with hooks and with the "ask" parameter in settings.json.

*How do these limits relate to prompt injection?*
Prompt injection can be direct, through user input, or indirect, through external data sources, and defenses must handle both. Alongside escalation triggers and scope limitations, the guide says input isolation, constitutional classifiers and limiting attack surfaces greatly reduce the risk.